An operations lead at a publishing house has watched the Helm install finish without errors. A colleague who is adding the company's manuscript-search server to Claude now asks which address to use, and she does not know where to look.

She has deployed MCP Tunnels, the private beta feature that connects Claude to MCP servers in a private network. The value her colleague needs in order to configure MCP servers in Claude is the tunnel domain. In a Helm deployment, the chart's setup Job writes that domain to a Kubernetes Secret. With the chart installed as `mcp-tunnel` in the `mcp-tunnel` namespace, this command reads the `tunnel-domain` key and base64-decodes it:

```shell
kubectl get secret mcp-tunnel -n mcp-tunnel \
  -o jsonpath='{.data.tunnel-domain}' | base64 -d
```

She passes the printed domain to her colleague, who can connect to Claude once the tunnel is up and running.